**When do the hosts I pulled for the rollback go back in? Self-hosted Claude Managed Agents, target release has grants.**

Last. For a rollback with workload authorization grants (WAG, in beta), you keep the hosts of each `wag` vault credential and authorization server out of the `mcp` lists, `CMA_MCP__ALLOWED_HOSTNAMES`, and any other setting that blocked startup. Finish this work before returning them:

1. Set `agent_identity.wag`.
2. Replace each missing or changed `wag` credential.
3. After a restore, repeat each deletion made after the backup, and stop an agent's access again if you had stopped it.

Only then put back what you removed. A restore can remove a `wag` credential, which leaves sessions calling its MCP server with another credential or none.